**"Think in Ensembles" — meaning what, for someone picking a research project?**

"Think in Ensembles" is one of seven key principles in the Intuition Pumps skill, a guide to generating research ideas that ships in Anthropic's bio-research plugin. It says that a scientist choosing a problem is picking a family of possible projects and is not committing to a singular path. The skill follows this with the statement "Flexibility is essential." The skill's final Problem Ideation Document also makes room for more than one route: it records floating parameters, which are the things that can adapt, and it lists a Plan B and a Plan C.